**Q: My MCP server calls an external API and needs the user's API key. I'd rather it never land in the model's context or the client's logs. Is there a way?**

Yes, use URL mode elicitation, in which a Model Context Protocol (MCP) server directs the user to an external URL instead of collecting input in the client. It suits servers whose external APIs need sensitive information such as credentials or payment information. The secret never passes through the LLM context, the MCP client or any intermediate MCP servers, which lowers the risk of exposure through client-side logging or other attack vectors. Form mode MUST NOT be used for such secrets.

```json
{
  "method": "elicitation/create",
  "params": {
    "mode": "url",
    "url": "https://mcp.example.com/ui/set_api_key",
    "message": "Please provide your API key to continue."
  }
}
```

Send this only to clients that support `url` mode. URL mode was introduced in the `2025-11-25` specification and may change in future revisions.